A beekeeping advice service lets another vendor's model reply once with a weather summary, then returns the chat to Claude Fable 5.1, which reasons about when to inspect the hives. The developer's question concerns the later turns: can that new reasoning, produced on top of a foreign reply, be sent back on subsequent requests?

It can. With preserved thinking on the Claude API, a `thinking` block is checked on replay to confirm that the conversation before it is unchanged. Claude Fable 5.1 thinking minted after a non-Claude model's turn stays valid.

Two conditions apply. The weather reply must have been appended after the existing history as an ordinary assistant message, holding `text` and `tool_use` content and no `thinking` blocks. Nothing earlier in the history may have changed. When both hold, thinking from before the foreign turn remains valid too.